# Briefing for maintenance and production leads: breakdown-to-next-report

**What it is for.** The `breakdown-to-next-report` skill belongs to Anthropic's Claude for Manufacturing plugin. Its argument is that the biggest share of MTTR (mean time to repair) usually goes to working out what is wrong, not to the repair. The skill handles that diagnostic work and then gets the answer into the production report so that it has not evaporated by the morning meeting.

**How staff call it.** Any of four phrases is a listed trigger: "breakdown to next report," "a machine went down," "run the breakdown chain," and "diagnose this and get it into the report."

**What the technician receives.** The skill directs Claude to produce a ranked list of likely causes. A complete entry has four parts:

- the evidence that supports the cause;
- the cheapest and fastest test that separates it from the other candidates;
- the expected fix;
- citations to the specific prior work orders behind it, so the technician can see what was done last time.

An entry without a citation has to be labelled a guess.

**What the report reader should check.** A diagnosis record and a downtime row in the MES (manufacturing execution system) can describe one stoppage, which creates a risk of counting it twice. The skill therefore requires two lines in its output: "Matched the diagnosis record to MES row <asset, started_at> on asset plus start time" and "counted once." A warning about a possible double count is not enough under the skill's rules, because a flag that omits the match rule leaves the reconciliation to the reader.